The fallback rule in the skill authoring reference of Anthropic's Small Business plugin makes it a hard design requirement that every skill works with zero connectors, because this audience has too much tool sprawl. The fallback is usually uploading a CSV or XLSX, pasting the text, forwarding the email, web research, or producing files for the owner to send manually. It is stated plainly rather than apologetically:

```
No connector for your carrier portal. Forward me the monthly statement email
and I'll do the rest — same output, one extra step for you.
```